MCP tunnels is a research preview feature whose management API moved on June 22, 2026. It went from `/v1/organizations/tunnels` on the Admin API to `/v1/tunnels` on the Claude API. The new surface uses the `workspace:manage_tunnels` WIF scope and this beta header:

```
anthropic-beta: mcp-tunnels-2026-06-22
```

The previous Admin API surface remains available during a migration window.